Devon runs the backend for a fitness-booking service that people connect to Claude through a remote MCP server. When a member revokes access or a long-lived credential lapses, his server answers renewal attempts with a home-made error label his team invented years ago for their own mobile app. A teammate suggested switching to `invalid_request` because it sounds standard.

Neither choice suits Claude's OAuth client. A refresh token is the credential Claude presents to the token endpoint to obtain a new access token. When that refresh token is no longer valid, the endpoint should return an RFC 6749-compliant error code, and the right one is `invalid_grant`, not `invalid_request` and not a custom code.

To avoid refresh failures, Devon maps every case in which a refresh token has stopped being valid to `invalid_grant` in his token endpoint's responses.